Sorting acquired contracts into tiers starts with how each can be assigned. An express ban on assignment without the counterparty's consent leads to Tier 1 or 2 under `consent-required`. A termination or consent right that the deal triggers through a change of control clause means Tier 3 and `coc-provision`. Unrestricted contracts, or those expressly assignable to affiliates or successors, land in Tier 4 as `auto-assign`. Having no assignment clause means Tier 2 and `silent`, while an unreadable or unlocatable clause produces `not_reviewed` and a manual review flag. These five mechanisms come from the integration-management skill in the corporate-legal plugin of Anthropic's claude-for-legal.